**Organization settings > Claude Ship: turning on Code Review**

Organization settings > Claude Ship is the claude.ai admin page where Code Review, the Claude Code feature that reviews GitHub pull requests, is turned on for a Claude organization. Its address is `claude.ai/admin-settings/claude-ship#code-review`. An Owner or a Claude Ship admin does this work: both turning Code Review on and changing its settings require the Owner role or the Claude Ship Admin permission in the Claude organization. The organization must also qualify for Code Review, which is the first thing to check before starting setup.